To work with meeting chat, a Windows app on the Zoom Meeting SDK needs the chat controller, an `IMeetingChatController`. The app gets it from `IMeetingService` by calling `GetMeetingChatController()`. In the Windows chat example of the Zoom plugin for Claude, the `initializeChat` function makes this call and returns early when the pointer is null:

```cpp
void initializeChat(IMeetingService* meetingService) {
    // Get the chat controller
    g_chatController = meetingService->GetMeetingChatController();
    if (!g_chatController) {
        std::cerr << "Failed to get chat controller" << std::endl;
        return;
    }
    // ...
}
```